The Guru MCP Server, which connects Anthropic's Claude to a company's knowledge, provides six tools. Guru's listing in the Claude marketplace gives them in this order:

- `answer_generation`
- `create_draft`
- `search_documents`
- `update_card`
- `list_knowledge_agents`
- `get_card_by_id`

The listing places these names under the heading "Tools", below its description of how the server grounds Claude's answers in verified, permission-aware information.